`modelDiscoveryEnabled`, `orgPluginSettings` and `builtinToolPolicy` joined Claude Desktop's managed configuration in v1.8089.0 (2026-05-19). They are MDM (mobile device management) keys, the names used for plist or registry deployment. `modelDiscoveryEnabled` is a boolean for model discovery. `orgPluginSettings` was listed as an object holding organization plugin settings, and `builtinToolPolicy` as an object holding the built-in tool policy.